# Pre-launch checklist: a Claude Compliance API integration spanning several organizations

Confirm each item before shipping an integration that reads and deletes content under one parent organization.

**☐ The origin of the delete key is recorded.** For projects in the new projects experience, reach depends on where and when the key was made. A Compliance Access Key created in claude.ai after June 2026 deletes them in its own organization only. A key created at admin.claude.com can delete them in any organization under the parent, as can most older keys that work across all organizations.

**☐ The 403 handler reads `error.details.error_code`.** An organization's compliance settings can refuse `DELETE /v1/compliance/apps/projects/{project_id}` on such a project, or `DELETE /v1/compliance/apps/chats/files/{claude_file_id}` on its files, whatever scopes the key has. The `permission_error` then carries `organization_requires_own_api_key` or `organization_compliance_restricted`. Branch on the code, since the two calls word the message differently.

**☐ A 404 in the new projects experience is never logged as a confirmed deletion.** File IDs captured before the file's most recent save usually return 404 while the file still exists. Some of these projects are not returned by the API at all, so the project and its files may remain.

**☐ The local session queue survives an availability gap.** Local sessions run on users' machines. While their endpoints are unavailable to the parent organization, every call, including the list, returns a 404 with this message:

```text
Local sessions are not available.
```

The session ID plays no part in that response, and the condition can pass. A test should show that queued IDs are retained when it appears.